**Worked example: family-history sentences projected to i2b2 2010 labels**

The clinical-note-extract skill in Anthropic's anthropics/healthcare repository codes each finding on three axes: `presence` (whether it is there), `temporality` (when) and `experiencer` (whose it is). The `experiencer` axis is `patient` by default, `family_member` for a relative, and `other` for a donor, fetus or other non-patient. For benchmark scoring against the i2b2/n2c2 2010 assertion task, the skill projects the three axes deterministically onto that task's flat 6-class label:

```
if experiencer != patient        → associated_with_someone_else
elif temporality == hypothetical → hypothetical
elif presence == absent          → absent
elif presence == possible        → possible
else                             → present
```

Three sentences from the skill's example table show the first rule at work.

1. "Mother with breast cancer." is coded present, current, family_member.
2. "No family history of early CAD." is coded absent, current, family_member.
3. "Father may have had Huntington's." is coded possible, historical, family_member.

Their `presence` values are all different, yet the projection tests `experiencer` first. None of the three has `patient` as experiencer, so each receives `associated_with_someone_else` and the later tests never run.

A sentence about the patient travels further down the list. "History of DVT in 2018." is coded present, historical, patient. It passes the experiencer test, is not hypothetical, and is neither absent nor possible, so it lands on `present`. The value `historical` has no class in i2b2, which means that a historical finding projects to `present`, `absent` or `possible` according to the other axes.